**How `"Code Reviewer"` resolves to `code-reviewer` in Claude Code**

Writing `"Code Reviewer"` where the name is `code-reviewer` differs in two ways, capitalization and the separator between words. Claude Code 2.1.140 (May 12, 2026) treated the first as a match for the second, because matching became insensitive to both case and separators. The improvement applied to the `subagent_type` value of the Agent tool.